**Remove deletes migrated work**

**Remove** appears on the home page banner and in **Settings > Privacy > Import** after Claude Desktop migrates from a cloud provider to Claude Enterprise. Users shouldn't click it in either place. It deletes their migrated chats, sessions, and projects, and that deletion includes any work they added after the migration.